**Q: Does Claude Code have anything built in that keeps working until a condition I set is met?**

Yes, the `/goal` command. It gives you a generator/evaluator loop out of the box, meaning that one model does the work while another judges whether it is finished. You set a completion condition, and a separate fast model checks that condition after every turn until it is met. The README of the anthropics/cwc-long-running-agents repo gives this example:

```
/goal every feature in PROGRESS.md is implemented, committed, and its tests pass
```

`/goal` works in interactive Claude Code, with `-p`, and in Remote Control.